`ThinkingConfigDisabled` has an effort ceiling on Claude Opus 5. This Java SDK class switches thinking off, and the Claude API accepts it for that model when effort is `HIGH` or lower, meaning `LOW`, `MEDIUM` or `HIGH`. Combined with `XHIGH` or `MAX`, it causes a 400. Effort is set through `OutputConfig`, so the highest level that can accompany disabled thinking on Claude Opus 5 is written like this:

```java
.outputConfig(OutputConfig.builder()
    .effort(OutputConfig.Effort.HIGH)
    .build())
```